A podcast editor lets producers say "cut the second ad break," and Claude turns that into a `trim_clip` call. The developer plans to compare `claude-haiku-5-5`, `claude-sonnet-5-6` and `claude-opus-5-6`, and has started writing a lookup table of which ones can have their arguments checked against a schema.

The table is unnecessary. Strict tool use is available on every model through the Messages API, and the applicable endpoint is `/v1/messages`. Setting `strict: true` on the `trim_clip` definition makes tool inputs follow its JSON Schema, so the comparison can keep one tool definition and vary the `model` value.

The guarantee of type-safe parameters applies when the stop reason is `tool_use`. On models later than Claude 5.5, a call that doesn't match its schema can in rare cases stop the response with `schema_enforcement_failed`. The editor should discard that response and not run its calls.